To control what appears in the "meeting info" surfaces of the Zoom Meeting SDK's Web Component View (the npm view created with `ZoomMtgEmbedded.createClient()`), a developer uses an option named `customize.meetingInfo`. The partner-built Zoom plugin for Claude, in anthropics/knowledge-work-plugins, describes it as the customization knob used most often. Like other Component View customization, it goes inside the `customize` object handed to the client's init call, written as `client.init({ customize: { ... } })`.